**`parent_agent_id` is null on my subagent's messages. Shouldn't every subagent message have a parent agent?**

No. On a `SessionMessage` in the TypeScript Agent SDK, `parent_agent_id` is set for messages from a nested subagent, meaning a subagent spawned by another subagent. In that case it holds the `agentId` of the subagent that did the spawning. A top-level subagent has no such parent, so its messages carry `null`. The value is also `null` for main-session messages and for older sessions.

Check your version as well: the field requires Claude Code v2.1.202 or later. The SDK version tracks the Claude Code version it bundles, so you need the SDK release with the same patch number or a later one.